"tool_use" is the stop reason that a Claude response on Amazon Bedrock carries when the model wants to call a tool. A stop reason is the value, read in Python as `response["stopReason"]`, that says why Claude stopped generating. On seeing "tool_use", the application runs the requested tool and adds the result to the conversation so that Claude can continue from it.